**Is `anthropic-version` mandatory when I remove an RBAC group member? And what value goes in it?**

It's optional on this call. The Claude API's beta Remove RBAC Group Member endpoint, which takes a User out of a role-based access control group, accepts `anthropic-version` as an optional string header. Anthropic's example request includes it with the value `2026-10-21`:

```bash
curl https://api.anthropic.com/v1/organizations/rbac_groups/$RBAC_GROUP_ID/members/$USER_ID \
    -X DELETE \
    -H 'anthropic-version: 2026-10-21' \
    -H "Authorization: Bearer $ANTHROPIC_API_KEY"
```

The endpoint belongs to the RBAC Groups API, so it is limited to Claude Enterprise organizations, and it can't alter membership of identity-provider groups (source type `"scim"`).